**Q: I'm filling in our vendor list. For Claude Enterprise, what role do I put down for Anthropic, and what is it allowed to do with our data?**

Put down "Processor." For Claude for Work, which covers both the Team and Enterprise plans, Anthropic acts as the Processor of the data on behalf of the customer, and your organization is the Controller of what its Users submit. The Processor role has a defined limit: Anthropic processes the data only as the customer instructs, and the purpose of that processing is to provide the Claude service. These roles come from Anthropic's Commercial Terms of Service. Consumer plans (Claude Free, Pro and Max) are covered separately.